Helen, an IT support specialist, is writing onboarding notes for engineers who run Claude Code in the terminal behind the office proxy. A reviewer asks whether Claude Code's WebSocket connections to the engineer's own machine will be sent out through the proxy, and whether the bypass list needs extra entries to prevent that.

No entry is needed for those connections. Claude Code never routes its WebSocket connections to `localhost`, `::1`, or `127.0.0.0/8` through the proxy. These are loopback addresses, meaning that they point back at the same computer, and `NO_PROXY`, the variable that lists hosts bypassing the proxy, doesn't need a loopback entry for them.

The guarantee is about Claude Code's WebSocket connections to those addresses. Helen's notes should word it that narrowly rather than extend it to all local traffic.